Reaching every Claude user with Claude account login requires publishing the OAuth app for review. Before that comes configuring the app for sign-in, which enables two entry points: sign-up from the developer's connector and sign-in from the product itself. The feature that lets users register and log in this way is Signing in with Claude, offered through Claude Platform OAuth while it is prerelease beta software.